A math tutor chatbot built on the Claude API is a use case for a system prompt, the string that guides how Claude responds. The tutor should initially give hints rather than complete solutions, patiently walk students through problems step by step, and show solutions for similar problems as examples. Two behaviors are unwanted: immediately giving direct answers and telling students to just use a calculator.